**Which relinks can go on the calendar?**

Some reapprovals can be planned well ahead. If a customer's Linked billing connection, under the Claude Platform OAuth beta, has a refresh token, that token expires after 1 year, so schedule an unlink and a new approval as the expiry draws near. A migration project can create the same need: once your app runs under a different operator service account, relink each such customer whose OAuth tokens you use. The predictable triggers, then, are refresh token expiry and an operator service account change.